**Fixing "No Claude model" and "Model unavailable" on direct cloud paths**

"No Claude model" and "Model unavailable" are connection errors of the Claude for M365 Office add-ins on paths that call a cloud provider directly. On Bedrock direct or Vertex AI direct, confirm that at least one Claude model, Claude Sonnet 4.5 or later, is enabled in your account and region. On Foundry direct, where the add-in calls a Microsoft Foundry resource, confirm that the resource Model catalog has at least one Claude model deployed under its default deployment name, for example `claude-opus-4-8`.